**Q: As quality owner I'd normally read through the finished customer copy and sign it. With the Claude for Manufacturing root-cause-capa skill, that's what I approve, yes?**

Not quite. Under that skill, the quality owner approves the redaction diff, the side-by-side record of every change from the internal 8D (the corrective-action report) to the customer version, rather than the redacted document. The reason given is that reading a clean customer version tells you nothing about what was taken out. The risk in a redaction also runs in both directions: something sensitive may have been left in, or something the customer needed may have been removed. The diff lists each change with its reason for you to check.